The founder of a device startup asks his team what happens to the study if their guesses about the benefit turn out wrong. The clinical-trial-protocol skill in Anthropic's anthropics/healthcare repository builds this check into Section 9.2 as three sensitivity analyses, which test the robustness of the sample size under alternative assumptions:

1. Effect size reduced by 20% (× 0.8), with a statement on whether the study is still adequately powered.
2. Effect size increased by 20% (× 1.2), noting the increased power.
3. Standard deviation increased by 20% (× 1.2), stating the impact on power.

Each scenario gets a recalculated N per arm. With an assumed effect of 10 units and a standard deviation of 15, the scenarios use 8, 12 and 18. The protocol also warns that the study may be underpowered or overpowered if the actual effect size or variance differs substantially from the assumptions.